Skiers chat with a resort concierge that must know the lift waits at this very minute. Its developer pastes "Summit lift: 12 min" at the top of the system prompt before each Claude API call, and caching never seems to save anything.

Claude's prompt cache matches the request from its first byte, so text that changes per request, placed ahead of the stable prefix, makes every request a full cache write. Timestamps, queue positions and status lines belong at the end of the newest user turn, after the last cache breakpoint (the marker that closes the cached portion).

```text
system prompt (stable)
earlier turns (unchanged)
newest user turn ... [last breakpoint] Summit lift: 12 min
```

Anthropic tested a 25-token status line. At the front of the system prompt it made each request write the whole conversation. At the end of the newest user turn it left the cache read intact.